A user uploads a photo of a whiteboard and types a question about it. The legacy Fable model can take both the picture and the words, but whatever it sends back is text, never an image. What the model knows on its own is most extensive and reliable through June 2026, a date known as the reliable knowledge cutoff, and its training data also ends in June 2026. The model with this profile is Claude Fable 5.1.